Scores for a language-tutoring app on the Claude API swing so much between runs that the developer cannot tell whether a new prompt helps. The eval's noise floor, the half-width of the paired-difference 95% confidence interval, is larger than the gain he hopes to see. His first instinct is to spend a week writing new cases.

A cheaper option comes first. The levers, in order of cost, are:

1. More reps, meaning repeat runs per case. This is the cheapest, and paired designs, which compare variants on the same cases, make reps go further.
2. More cases.
3. A pairwise or continuous metric in place of a binary pass/fail one.
4. Trimming to the discriminating cases, those that separate variants, while iterating, then confirming on the full set at the end.

He raises the rep count, recomputes the floor, and writes cases only if it is still too large.